A book publisher whose Claude organization stores its data outside the US has planned a small automation. When an editor requests a new reference site, a script would add it to the hosts that Claude can call from Slack.

The script would use domain entries in the Claude Tag API, a beta (header `experimental-claude-tag-2026-10-21`) for Claude Enterprise organizations only. A domain entry allows or blocks Claude's requests to the hosts it names. The plan hits a limit: organizations with restricted changes can't add or update domain entries, and that group includes organizations that store data outside the US.

The limit comes from the organization, so an Enterprise Admin API key with the `write:claude_tag` scope doesn't lift it. Both creating an entry for a new site and editing an existing entry's match fields fall under it, and the publisher should drop those steps from the design.